**`user_profile_ids[]` on List External Storage**

`user_profile_ids[]` is an optional query parameter, an array of strings, on the Claude API's beta List External Storage endpoint (`GET /v1/organizations/external_storage`). It filters the list so that only External Storage bound to one of the supplied user profile IDs is returned. User profile IDs have the form `uprof_...`. The array accepts at most 10 entries, and an ID that is repeated counts each time it appears.

```
GET /v1/organizations/external_storage?user_profile_ids[]=uprof_01SDCCSbTxrXDpWc1phhtcfK
```